**Q: Our setup guide says to install Claude Code first and then the Python Claude Agent SDK. Is the separate Claude Code install really needed?**

That step is out of date for version 0.1.8 and later. Starting with 0.1.8, the Python Claude Agent SDK included Claude Code in the package by default, which removed the requirement to install it separately. You can drop that step from the guide if your team runs 0.1.8 or newer.

A separate install remained possible. If you do want the SDK to run a separately installed build of Claude Code instead of the bundled one, that release directed you to set the `cli_path` field in the SDK's options.